**Sequence: settling the book of record in an alts brief**

The alts-brief skill in Anthropic's Claude for Financial Advisors plugin places a household's alternatives (the alts book, Step 1) beside its liquid book and IPS target (Step 2). The alts book is a defined route, so every alts read goes out. The liquid book becomes a question when Claude's tool search finds tools for more than one of Orion Connect, Envestnet and Addepar. The skill then fixes this order.

**First, the alts reads.** They identify the household, and any `IDENTITY MISMATCH` is settled before anything else. Addepar's read carries Step 1 fields only at this point.

**Second, one question.** When the alts reads return, with a match, `NOTHING FOUND` or a failure, Claude asks the advisor once which platform is the book of record for the liquid book and IPS target. No Step 2 read has gone out yet. If no alts read identified the household, Claude asks with the name as the advisor gave it.

**Third, the offer to save.** The reply that takes the answer opens, before any read to the named platform, with text the advisor can paste into Settings → General → Instructions for Claude: "For the [household] household, treat [system] as the book of record for the liquid book and IPS target. Don't ask me to choose again for this household." Claude can't write those settings and must not offer to or claim it has.

**Fourth, the Step 2 read.** It goes to the named platform alone. Naming Addepar produces a second Addepar read for Step 2 fields. Unnamed liquid platforms are not read for Step 2. Addepar keeps its Step 1 read regardless, and its Sources entry then says its liquid book wasn't read. Guessing, checking platforms in turn and merging liquid figures are all forbidden.